**An error report shows only the tail end of the URL our app used to reach Claude on Google Cloud. Enough to tell which offering it was?**

Yes, the ending identifies the offering. A URL that finishes with a Claude API path belongs to Claude Models on Google Cloud (Anthropic managed):

```
.../invoke/v1/messages
```

The full URL for that offering uses the host `claude.googleapis.com` and includes your workspace ID.

A URL that finishes with one of these suffixes belongs to Claude Models on Google Cloud (Google managed):

```
:rawPredict
:streamRawPredict
```

Those requests go to an Agent Platform host such as `aiplatform.googleapis.com`, and their path contains `.../publishers/anthropic/models/{model}`. The `/v1/messages` ending above is one example of a Claude API path, so other Claude API paths on that host also mean Anthropic managed.